**`data_residency.workspace_geo`**

`workspace_geo` names the geographic region for workspace data storage. It is a field of the `data_residency` object in the Claude API's beta Create Workspace endpoint (`POST /v1/organizations/workspaces`). The field accepts just one geo value, `"us"`, and it defaults to `"us"` when omitted. Once the Workspace has been created, `workspace_geo` is immutable.

```json
{
  "name": "Production",
  "data_residency": {
    "workspace_geo": "us"
  }
}
```